**Is the `tunnel_token` value sensitive?**

*My debug output prints the whole JSON that comes back when I reveal a tunnel token. The `tunnel_token` field is just a label, isn't it?*

It's the secret itself. In the `BetaTunnelToken` object returned by `POST /v1/tunnels/{tunnel_id}/reveal_token` in the Claude API's Tunnels API, the `tunnel_token` string is the connector token used to run the tunnel, and it must be treated as a credential. The label you may be thinking of is the `type` field, whose value is the fixed string `"tunnel_token"`. Remove the `tunnel_token` field from your debug output. This endpoint belongs to a research preview that requires the `anthropic-beta: mcp-tunnels-2026-06-22` header and may change without a deprecation period.